As orders grew, a custom T-shirt printer added two more machines to the Docker Compose deployment that links Claude to its order system. The developer expects each machine to look after its own certificate, just as the original one does.

In a Docker Compose install of an MCP tunnel in Claude Enterprise, only the first host renews the server certificate, using the daily schedule from setup. Each new certificate has to be copied to any added hosts. To read the expiry date, run this on every host, from the install's deployment directory:

```bash
sudo openssl x509 -in data/tls.crt -noout -enddate
```

While renewal works, the date stays about 30 days away or more. This renewal covers installs that use a setup token or your own certificate authority (CA). With the **Your own server certificate** option, you renew the certificate yourself.